**Questions about matching SPIFFE IDs in an Anthropic federation rule**

A federation rule in Workload Identity Federation decides which identity tokens may be exchanged for Claude API access, and as which Anthropic service account. For SPIFFE workloads, `subject_prefix` is compared with the token's `sub` claim, which is the SPIFFE ID.

*Is there a fixed path layout to match?*
No. Operators define the path, so write `subject_prefix` to fit whatever your registration entries use. Two layouts are common. The `ClusterSPIFFEID` resource in spire-controller-manager emits `spiffe://<trust-domain>/ns/<namespace>/sa/<service-account>` by default. VM and bare-metal workloads commonly use `spiffe://<trust-domain>/host/<hostname>/<service>`.

*How do I admit exactly one workload?*
Give the complete SPIFFE ID and leave off the trailing `*`, as in `spiffe://prod.example.com/ns/inference/sa/worker`.

*What happens with `spiffe://prod.example.com/*`?*
Every workload in the trust domain matches. Keep the `match` block at the narrowest scope that fits the use case.

*Can one rule cover a namespace?*
Yes. `spiffe://prod.example.com/ns/inference/*` matches each workload registered under the `inference` namespace. Use it only if all of them should map to the same service account.

*A second namespace needs access. Should I shorten the prefix?*
Add a new rule and a new Anthropic service account for that namespace, and leave the first rule as narrow as it was.

*We run two SPIRE trust domains. Can they share one federation issuer?*
Register two. Signing keys and the OIDC Discovery Provider, which publishes those keys, belong to a single trust domain. Attach each rule to the issuer that owns the SPIFFE IDs in its `subject_prefix`.